Correcting a single word or number in something Claude built doesn't require a new request to Claude. A spreadsheet value is changed by clicking the cell and typing, and a whiteboard by rearranging its contents; these two kinds, Claude Sheets and Claude Whiteboards, are betas on the paid plans. Slides, documents and designs accept typing, dragging and resizing once the user clicks into them. This direct editing is the way to make small fixes to a Claude artifact.